Part 3 of the ai-governance-legal cold-start interview, in Anthropic's claude-for-legal repository, is called "Use case registry and red lines" and is allotted 4-5 minutes. Before presenting any scenarios, it asks whether the user has an existing AI use case registry, an AI policy, or a list of approved/prohibited AI tools. The user can paste the contents, share a file path, or say 'no'. When a document is shared, the skill extracts its positions and skips the scenarios that are already covered.